**Starting an agent with a repo already cloned (Python)**

To give a Claude Managed Agents agent the `main` branch of `anthropics/claude-cookbooks`, describe the repository as a resource and pass it in when the session is created. You need an agent (`reviewer`), an Anthropic-hosted `anthropic_cloud` environment (`env`) and a GitHub token (`GH_TOKEN`); a self-hosted sandbox can't be used for this.

```python
repo = {
    "type": "github_repository",
    "url": "https://github.com/anthropics/claude-cookbooks",
    "authorization_token": GH_TOKEN,
    "checkout": {"type": "branch", "name": "main"},
}
session = client.beta.sessions.create(
    agent=reviewer.id,
    environment_id=env.id,
    title="Cookbook audit",
    resources=[repo],
    betas=["managed-agents-2026-04-01"],
)
```

The Python SDK method that does this is the beta call `client.beta.sessions.create`.